**`approve_each_round`: yes and no**

`approve_each_round` puts a human decision in front of every round of eval hill-climbing on a Claude-powered app. When it is set, the user is shown the proposed diff and a one-line rationale, and the eval waits. A yes lets the round run. A no is counted as a reverted round, and the reason that the user gave is written into `change.md`.